Scheduled tasks in Claude Cowork run in the cloud, meaning on Anthropic's servers instead of the user's computer. They run even with no device online, and they no longer need the computer to be awake. Scheduled tasks are available in Cowork on desktop, web, and mobile.